Hannah leads a product team whose tickets live in Linear, whose discussions happen in Slack, and whose code is on GitHub. She copies text from all three into her prompts for Claude. She also does some steps herself in an ordinary desktop application, and she clicks through her other Claude conversations one at a time to see how they are going.

A session in the Code tab of Claude Desktop can take over much of that. Hannah can connect external tools such as GitHub, Slack, and Linear; connectors are reached through the **+** button next to the prompt box. She can let Claude open apps and control her screen for the steps in that desktop application. She can also let Claude check on her other sessions, message them, or archive them.